Several people at Lucia's design agency add new staff, and she has found an invitation that nobody remembers sending. Her workaround so far has been asking around in chat.

Get Invite, the Claude API endpoint `GET /v1/organizations/invites/{invite_id}` in the beta organization API, returns an invite that includes a `created_by` field. In the example response, `created_by` is an object rather than a plain string. Its `type` is `"user_actor"`, and its `user_id` has the `user_` prefix:

```json
"created_by": {
  "type": "user_actor",
  "user_id": "user_01WxYzAbCdEfGhJkMnPqRsTu"
}
```

Lucia retrieves the invite by its ID and reads the nested `user_id`. Any script she writes has to step into the `created_by` object to reach that value.